**How the SDK thread helper rebuilds a lost thread**

The SDK thread helper, which builds the requests of a message thread (Claude API beta), responds to a `thread_not_found` 404 without your involvement. It sends the replay, a new create request with the full conversation, one time, and omits the `cache_control` breakpoints of earlier turns. It may not filter everything: the replay can contain a response that stopped with `schema_enforcement_failed`, and such a response should be left out of a replay.